**A helper script whose location is built at run time**

Dmitri's plugin sits at the top level of his Claude Code plugin marketplace, the repository his research group installs plugins from. It runs `run.sh`, which lives in a git submodule under `vendor/tool`. His wrapper script assembles that location from variables while it runs, and no configuration spells it out.

That hides the dependency. When someone adds a marketplace, Claude Code v2.1.295 or later fetches only the submodules that hold plugin files. For a plugin at the marketplace root, it reads the paths in the plugin's hook or server configuration to find out whether the plugin needs the submodules. It can't see a path that a script builds while it runs.

Dmitri writes the path out in the hook configuration:

```
${CLAUDE_PLUGIN_ROOT}/vendor/tool/run.sh
```

With that reference in place, Claude Code fetches every submodule in the repository.